A paralegal has been asked to gather background on a lawyer-recommendation plugin before the team's next meeting. The marketplace description runs only a few sentences, and she wants to know where to read further.

The plugin is TopCounsel by The L Suite, which is listed in the Claude marketplace and offers recommendations of outside counsel (external lawyers) from in-house counsel (lawyers on a company's staff). Its listing closes its description with two addresses: "Learn more at topcounsel.ai and lsuite.co." Those are the two sites that it names for more information. She can take the basics from the marketplace page itself, such as the plugin's purpose of finding the right outside counsel for a specific matter, and then visit topcounsel.ai and lsuite.co to continue her research.